**Decision guide: picking a message operation in the Zoom Mail API**

This guide draws on the Mail reference of the Zoom plugin, a partner-built Claude plugin in Anthropic's knowledge-work-plugins repository. Each answer gives the method, the path and the operation ID.

**Do you need to see what is in the mailbox?** GET `/emails/mailboxes/{email}/messages` lists emails (`list_emails`). For one email, call GET `/emails/mailboxes/{email}/messages/{messageId}` (`get_email`).

**Is it an attachment that you want?** Attachments have their own endpoint, which takes both a message ID and an attachment ID: GET `/emails/mailboxes/{email}/messages/{messageId}/attachments/{attachmentId}` (`get_email_attachment`).

**Are you creating or sending?** POST `/emails/mailboxes/{email}/messages` creates an email (`create_email`). Sending is a distinct call, POST `/emails/mailboxes/{email}/messages/send` (`send_email`).

**Does one email need changing or removing?** There are four choices:

- To update it, POST to `/emails/mailboxes/{email}/messages/{messageId}/modify` (`update_email`).
- To move it to the TRASH folder, POST to the `/trash` sub-path of the same message (`trash_email`).
- To bring it out of TRASH, POST to the `/untrash` sub-path (`untrash_email`).
- To delete it, send DELETE to `/emails/mailboxes/{email}/messages/{messageId}` (`delete_email`).

**Are several emails involved?** Two batch operations act on a specified set of emails, and both use POST, including the one that deletes:

```
POST /emails/mailboxes/{email}/messages/batchModify  batch_modify_emails
POST /emails/mailboxes/{email}/messages/batchDelete  batch_delete_emails
```